Notability Learn, the Claude-powered study layer in the Notability note-taking app, was built to put unused notes to work. Senior Engineer Matt Todd described the problem this way: "Most notes students take are one touch: they create them and never view them again." Notability's goal was exam preparation that requires students to assemble or organize nothing beyond the notes they already have. Chief Product Officer Marc Provost said Learn is "like a personal trainer."